Years of wallet history are being loaded into Tres Finance, and the bookkeeper who started the job expected the chat to stay with it until the end. Instead, Claude reported a commit ID and finished its reply. Version 1 of the `tres-data-collection-commit` skill in the TRES Finance plugin is intentionally designed this way: it exits right after triggering the Commit, Tres's data-collection run, without waiting for completion. The skill gives its reason: "full-data commits can take a long time, and polling synchronously inside chat is painful at the long end."

The `triggerCommit` mutation enqueues the job and does not block. Balances typically appear within a few minutes, while full collection can take longer depending on history length and the number of wallets. The returned `commitId` lets the bookkeeper refer to the job later, and deeper diagnostics are in the TRES UI under Data Collection logs.